**Q: How big is the Zoom Calendar API? I'm trying to estimate how much surface an integration might have to touch.**

By the count in the partner-built Zoom plugin's Calendar inventory (anthropics/knowledge-work-plugins), the Zoom Calendar API has 28 endpoint operations. They are spread across 16 path templates and grouped under 7 tags, the labels that sort operations by topic. The events tag is the largest, with 9 operations. The acl tag and the calendar list tag have 5 operations each, calendars has 4, and settings has 3. Two tags hold a single operation: colors has 1 and freebusy has 1. There are more operations than path templates because one path, such as `/calendars/{calId}`, can accept several HTTP methods.